On deployment day, a DevOps engineer named Lucas has filled in every Zoom credential for his team's Zoom Phone integration. Before he ships, he wants to know which ordinary application settings, the ones that don't begin with `ZOOM_`, usually belong in the environment too.

The Zoom plugin for Claude answers this in its Zoom Phone reference, which lists four common runtime keys apart from the Zoom-specific variables:

- `NEXTAUTH_URL` (if using NextAuth)
- `NEXTAUTH_SECRET` (if using NextAuth)
- `PORT`
- `NODE_ENV`

Two of them come with a condition. `NEXTAUTH_URL` and `NEXTAUTH_SECRET` apply if the app uses NextAuth, so Lucas checks with the developers first. If the app uses it, he adds both keys, and if it does not, he skips them. `PORT` and `NODE_ENV` are listed with no such condition, so he adds those to the deployment environment alongside the Zoom OAuth, webhook and Smart Embed variables.